Is reasoning gone once a model has ignored it? Not unless the application deleted it. The Claude API never edits the messages it receives, and skipping an unreadable thinking block doesn't register as altering the conversation. So after moving from Claude Fable 5.1 to Claude Opus 5.5 and returning, the blocks of each model are still valid. This is how preserved thinking, the feature that determines which resent thinking blocks a model can use, treats a round trip.